**We're sizing costs for an app on Zoom Meeting SDK, and I assumed more attendees means more billable minutes. Is that how it works?**

Not according to the billing table in the Zoom plugin's minutes-calculation guide (`partner-built/zoom-plugin` in anthropics/knowledge-work-plugins). The table lists host minutes as the billing unit for Meeting SDK, and host minutes are based on meeting duration, not on participant count. The per-attendee model you have in mind is what the same table gives for Video SDK, which is billed in participant-minutes, the sum of each participant's session duration. By that table, then, headcount affects a Video SDK total, while a Meeting SDK total follows how long the meeting ran.